Teardown is the memory cleanup that a self-hosted Claude Managed Agents worker (beta) performs when you stop it gracefully during a session or stop the session's work item. New and changed memory files are uploaded to their stores, and the store directories are removed. Deletions are not sent, so a memory the agent deleted stays stored unless an earlier sync already took it out. A killed worker skips teardown entirely: its unsynced edits are lost, and the store directories are left on the filesystem.